**Q: I already chat with Claude daily. Isn't that all "working agentically" means?**

No. The Claude Academy course AI Fluency for Scientists (beta) draws a distinction. In a chat you direct every step, so the AI saves you time only while you are there. Working agentically means handing over a whole workflow, and it comes with a second question: how to know whether you can trust the result. The course part "Learn to work agentically" covers both. You finish it with a tested skill that does part of your work the way you would, and an agent that reports on your field every week.